# How to keep Claude API costs optimized after the first pass

The cost-quality frontier is the set of configurations where you cannot get cheaper without losing accuracy. On the Claude API that frontier moves, so cost optimization is a repeated process. These steps follow the advice of the Claude Cookbook guide "Cost Optimization on the Claude API" (August 9, 2026).

1. **Get an eval in place.** You need test cases with known correct outcomes so that each configuration earns a pass rate. If building them is new to you, begin with "Demystifying evals for AI agents", along with the webinar "Evals for AI agents: how product builders get the most out of every new model."

2. **Log dollars per task.** Roll usage up per completed task. Per-token price is a different quantity: a cheaper model that needs more turns or retries can cost more end to end.

3. **Leave both running.** The eval and the cost logging belong in your loop after the initial project ends.

4. **Watch three triggers.** The frontier shifts when your workload changes, when new models ship, and when your eval set expands to include edge cases that production has surfaced.

5. **Rerun the sweep when a trigger fires.** A sweep runs each candidate configuration against the eval and records pass rate beside cost. Before a production decision, aim for around fifty eval cases and at least five trials per configuration to minimize nondeterministic variance.

6. **Revisit levers you skipped.** A technique that didn't fit earlier, such as tool search or context editing, might help later once the workload looks different.